**I assumed the Compliance API Activity Feed was oldest-first, so I've been reading to the "end" to find fresh events. My results look backwards.**

They look backwards because the feed returns activities newest first. When two activities share a `created_at` value, the activity ID breaks the tie.

To catch up to real time, page forward with `before_id`:

1. Request a page using your saved cursor as `before_id`.
2. Keep walking pages forward while `has_more` is `true`.
3. When a response has `has_more` set to `false`, you have reached the present.
4. Save that final response's `first_id` as your new cursor.

The next run starts from that cursor. New events become queryable within 1 minute of occurring.